**Decision guide: entity resolution or entity summarization?**

The Claude Cookbook knowledge graph guide (March 23, 2026, Python) includes two steps that run on `claude-sonnet-5-5` after extraction. They fix different problems.

**Choose entity resolution when the question is which names refer to the same thing.** Resolution takes the names of one entity type, each with the one-line description produced at extraction, and returns clusters. The descriptions supply the disambiguation context, which keeps the Armstrong who first walked on the Moon apart from the Armstrong who played jazz trumpet. The call uses structured outputs, where a Pydantic model fixes the response shape:

```python
class Cluster(BaseModel):
    canonical: str
    aliases: list[str]

class ResolvedClusters(BaseModel):
    clusters: list[Cluster]

response = client.messages.parse(
    model="claude-sonnet-5-5",
    max_tokens=4096,
    messages=[{"role": "user", "content": prompt}],
    output_format=ResolvedClusters,
)
clusters = response.parsed_output.clusters
```

Here `client` is `anthropic.Anthropic()` and `prompt` is the clustering instruction with the entity list filled in.

**Choose entity summarization when the nodes are correct but their content is thin.** After assembly, a node holds only the one-line description from the first document that mentioned it. For hub nodes, those that turn up in many documents, summarization pools every mention, adds the node's graph neighborhood as context, and asks Claude for a full profile. The profile is what you surface in search results or pass to downstream question answering.

**When both apply, resolve first.** Summarization works on the assembled graph, and the graph is assembled from canonical names. The short descriptions therefore serve twice: as evidence during clustering, then as a node's initial content until a hub receives its profile.